**RFC 6570 URI templates in MCP resources**

RFC 6570 URI templates are the mechanism behind dynamic resources in the Model Context Protocol (MCP). A resource is data identified by a URI, and a template puts a variable in braces inside that URI so that one registration can serve many URIs. The `build-mcp-server` skill in Anthropic's `mcp-server-dev` plugin gives two examples: `file:///{path}` for reading files and `db://{table}` for a dynamic family of things.